**Quick inventory, please: with a `self_hosted` Claude Managed Agents environment, what data does Anthropic still handle?**

Three things:

1. **Tool inputs and outputs.** These flow to Anthropic's control plane so that the model can see the results of what ran in your container.
2. **The agent's skills.** Anthropic stores them, and your sandbox receives a copy for the session.
3. **The contents of attached memory stores.** Anthropic stores these as well and they are copied into your sandbox for the session. Changes made to memory sync back.

What remains with you is the sandbox's filesystem contents and its network egress. Separately, `web_search` and `web_fetch` execute on Anthropic's servers in both `cloud` and `self_hosted` environments, so they don't use your container's network at all.